A veterinary clinic chain wants Claude Enterprise to read appointment slots from a scheduling server that runs inside its network, and the developer has a Compose file ready but nowhere to say which servers get exposed. An MCP tunnel, the stack that links claude.ai to private MCP servers, takes those settings from two YAML files when it is deployed with Docker Compose.

Both files live in the `config/` folder of the deployment directory:

- `config/mcp-proxy.yaml` configures the proxy (`mcp-proxy`), including its routes and TLS files.
- `config/tunnel-client.yaml` configures the tunnel client, including the tunnel ID and the location of the connect token.

The Compose file mounts each one read-only into its own container. Once both files are written, set their permissions from the deployment directory:

```bash
chmod 644 config/*.yaml
```